Tom administers IT for a law firm with two hundred staff on the Claude Enterprise plan. His current approach to old conversations is a quarterly email asking everyone to clean up their own chats, and he would prefer one rule that applies to the whole firm.

The Claude Enterprise plan offers configurable data retention: an organization-wide retention period can be set for the organization. The setting belongs to two roles, Primary Owners and Owners. If Tom holds one of those roles in the firm's Claude organization, he can set the period himself. Otherwise, he should take the chosen period to someone who is a Primary Owner or Owner and have them configure it. Because the period applies across the organization, he can agree on its length with the firm's partners first.